**Our school's Wi-Fi is unreliable. Can I get the Train the Trainer slides onto my laptop ahead of time, or print them?**

You can do both. Open the "Deck and facilitator guide" lesson in Claude Academy's "AI Fluency for pK-12: Train the Trainer" course and use its Download menu. The menu saves the deck and the facilitator guide in either of two formats, PDF or HTML. With a downloaded copy you can present the workshop offline, and you can also print handouts from it. Save the files while you still have a working connection, before you get to the room.